A project-scaffolding tool lets Claude create files in the current directory. The developer already confirms that `path` is a string, and then realizes that `../../other/config` is a string too.

A `path` in a Claude API tool input is untrusted model output, and schema validation does not check where it points. A Python tool loop should resolve it and confine it to a project root before writing. Here `block` is a `tool_use` block with validated input, and `run_tool` is the app's own dispatcher:

```python
from pathlib import Path

ROOT = Path.cwd().resolve()

tool_results = []
for block in tool_uses:
    args = block.input
    target = (ROOT / args["path"]).resolve()
    if not target.is_relative_to(ROOT):
        tool_results.append({"type": "tool_result", "tool_use_id": block.id, "is_error": True,
                             "content": "path escapes the project root"})
        continue
    tool_results.append({"type": "tool_result", "tool_use_id": block.id,
                         "content": run_tool(block.name, {**args, "path": str(target)})})
```

The test catches escapes through `..`, absolute paths and symlinks. A rejected path earns an error result, and an accepted one reaches the tool as the resolved `str(target)`.